**What is "Social Posts Skills - Automations.app"? I came across the name while looking for Claude plugins.**

It is a plugin listed in the Claude marketplace on claude.com. It bundles 15 Agent Skills for organic social media posts, and its listing describes those skills as platform-neutral, so they are not written for one particular social network. The individual skills handle separate jobs: social-content-calendar plans an editorial calendar, for example, while social-carousel-storyboard lays out a multi-card carousel. The marketplace page for Social Posts Skills - Automations.app offers an "Add to Claude" button.